**Two problems when wrapping a native library for .NET**

Wrapping a native C++ library for .NET raises two problems that the Zoom plugin's `video-sdk/windows` skill addresses with C++/CLI patterns it says work for any native library. First, native types should stay out of managed headers, and the skill solves this with `void*` pointers. Second, when native code holds a reference to a managed object, the garbage collector must not collect it. For that second case the skill's tool is the following:

```cpp
gcroot<T^>
```